**Where a rule goes in a commerce agent**

How often a rule applies decides where it is written in the shopping and merchant agents of anthropics/commerce-agents. The three candidate locations are a skill, the prompt and a tool description. This placement principle is paired with another, that the conversation is owned by one model. Together the two form the first entry under "Design rules" in the repository's CLAUDE.md.